**Which columns may be empty**

A ski resort operator loads Claude session records into a database where the person's email and the workspace are required columns. At the end of the season, inserts start failing.

Local session objects from the Compliance API (Claude Enterprise sessions run on users' machines) guarantee only one of the identity fields. A record can look like this:

```json
{
  "workspace_id": null,
  "user": {
    "id": "user_01HqRsTuVwXyZaBcDeFgHiJk",
    "email_address": null
  }
}
```

`user.id` is always set and survives account deletion, so it is the column to require and to group by. `user.email_address` is `null` when the account has been deleted, and also when the user is no longer a member of an organization that the Compliance Access Key can read. `workspace_id` is `null` when the session was not associated with a workspace. Both columns need to accept nulls.